The operations manager of a growing travel agency is preparing next quarter's software budget. Her booking agents have asked for an assistant they can call on inside their Slack channels, and she has to know which Claude plan to put in the proposal before it goes to finance.

What the agents are describing is Claude Tag, a Slack integration that runs `@Claude` in a team's channels as the organization's shared identity with admin-configured access. Claude Tag is available on Team and Enterprise plans, so her proposal should name one of those two.

Once the agency is on a Team or Enterprise plan and Claude Tag is set up, any agent in a channel can tag `@Claude` into a thread and give it a task. The Claude Tag documentation on claude.com covers setup and use.